A 404 is weak evidence that a project in claude.ai's new projects experience was deleted. It usually means the project is gone only when a read such as List projects returned it just before the delete; any other 404, or a 403, settles nothing. Getting the project back shows it is not deleted yet. This check applies when the final Delete project call gave something other than 200, the status that confirms removal. It uses Get project details in the Compliance API (Claude Enterprise), with a read-scoped key covering the project's organization.